A biology researcher keeps his analysis scripts on GitHub but has never written code that talks to the site's programming interface. He assumes that letting Claude Code work with his projects will mean learning to compose requests and manage sign-in details by hand.

With the GitHub plugin for Claude Code, the process has two parts. First he connects his GitHub account. After that he interacts with his repositories in natural language, typing what he wants, for example "List open issues assigned to me". He doesn't have to construct the requests himself, because the plugin handles authentication and API calls automatically. The order matters: the account connection comes before the natural-language requests. Behind the conversation, the plugin links Claude Code to GitHub's platform through the official GitHub MCP server.